Claude Fable 5 (`claude-fable-5`), Claude Sonnet 4.6 (`claude-sonnet-4-6`) and Claude Haiku 4.5 (`claude-haiku-4-5-20251001`) share a feature with four Opus models: Claude Opus 4.8 (`claude-opus-4-8`), Claude Opus 4.7 (`claude-opus-4-7`), Claude Opus 4.6 (`claude-opus-4-6`) and Claude Opus 4.5 (`claude-opus-4-5-20251101`). These are the models for which the Claude API supports service tiers through the Messages API. The feature is legacy, and its Priority Tier is limited to organizations holding an existing commitment.